How much did the measuring cost, and how much had the user allowed for it? After an eval-based latency search that compares many changes to a Claude API workload, both figures appear together in the final report. The approved figure is the budget for measuring, which is a different thing from the cost limit per task. Approved budget and actual spending are stated in the section called "the rules written beforehand", next to the decision rules that the search fixed in advance.